**I've been assuming the Manatal plugin for Claude can only look candidates up and can't add anything to their records. Is that right?**

That is mistaken. The Manatal plugin for Claude has candidate tools for both writing and reading. For writing, it provides `create_candidate` for a new candidate, `add_candidate_education` and `add_candidate_experience` for education and experience entries, and `add_candidate_to_job` for adding a candidate to a job. For reading, it provides `get_candidate`, along with three list tools: `list_candidate_educations`, `list_candidate_experiences` and `list_candidate_tags`. Education and experience each have an add tool paired with a list tool, while candidate tags appear through `list_candidate_tags`.